The config template for a brewery's tasting-notes generator has a blank line labeled "API key". The C# developer has searched the Claude Console for a way to fill it and found nothing. The brewery uses Claude Models on Google Cloud (Anthropic managed), the Claude API that Anthropic operates and customers reach through a Google Cloud project.

That line can be deleted. This platform authenticates with Google access tokens rather than Anthropic API keys, and the Claude Console can't create keys for its organization. The SDK client, which is in beta, fetches a token from Google's Application Default Credentials. For local work, she signs in and installs the package:

```bash
gcloud auth application-default login
dotnet add package Anthropic.GoogleCloud
```

```csharp
using Anthropic.GoogleCloud;

var client = new AnthropicGoogleCloudClient();
```

The client still needs a project ID and a workspace ID, and her identity needs `roles/claude.user` on the project.